**Q: Is "retry all 5xx, never retry 4xx" a safe rule for the Claude API?**

It is nearly right, but it mishandles 429. On the server side your rule holds: 500 `api_error` (an Anthropic service issue) and 529 `overloaded_error` (the API is temporarily overloaded) are both retryable.

Among the 4xx statuses, 429 `rate_limit_error` is the exception. It is retryable when it means too many requests, and it is not retryable when it comes from a monthly spend cap.

The remaining client-side errors fit your rule. Do not retry 400 `invalid_request_error`, 401 `authentication_error`, 402 `billing_error`, 403 `permission_error`, 404 `not_found_error` or 413 `request_too_large`. Those point to the request, the credential, billing or access, and each needs a fix instead of another attempt.